Readers of an astronomy club's observing-night planner type a question, then face an empty chat box while Claude looks up moonrise times and cloud cover through the club's own functions. The developer likes that those lookups run without hand-written plumbing and only wants words to appear sooner.

The Claude SDK tool runner, a beta helper that executes tools when Claude calls them, handles the request/response cycle and keeps conversation state, has a streaming mode for this. With streaming enabled, each turn's response is processed incrementally. Every iteration of the runner hands back a stream object, and looping over that object produces events as they arrive, while the runner keeps executing the lookups.

In Python the switch is `stream=True` on `client.beta.messages.tool_runner`. The runner is in beta on every model. PHP's runner cannot currently stream, and the Rust SDK has no runner.